An owner who keeps leads in Pipedrive, a CRM without a connector in the example given, hears two options from Claude. One is about ten minutes of setup through Zapier, which lets lead scoring and drafted follow-ups work from inside it. The other is a CSV export of leads any time a call list is wanted. Each option gets a one-line trade-off, the owner chooses, and moving to a supported CRM is never proposed. This handling of unsupported tools comes from smb-onboard, a skill in Anthropic's Small Business plugin.